**The `files-api-2025-04-14` header in existing Ruby code**

The header value `files-api-2025-04-14` marks Ruby code written while the Claude Files API was still in beta. Now that the feature is out of beta, such code should be migrated to `client.files`, which takes no beta header. The target form requires Anthropic Ruby SDK 1.64.0 or later, so a project on an earlier release has to upgrade the SDK as part of the move.